The file `token-refresh.md` is one of the examples in the OAuth skill of the partner-built Zoom plugin, a Claude plugin for planning, building and debugging Zoom integrations that lives in Anthropic's knowledge-work-plugins repository on GitHub. Titled "Token Refresh", it contains no implementation of its own. For details it refers readers to the skill's concept page `oauth-flows.md` and to four official Zoom sample repositories on GitHub: zoom/oauth-sample-app, zoom/server-to-server-oauth-token, zoom/server-to-server-oauth-starter-api and zoom/user-level-oauth-starter.